**Before I pick a model for a recurring agent job, which Claude models can run on a schedule? Only the newest ones?**

Scheduled deployments, the beta Claude Managed Agents feature that starts agent sessions on a cron schedule, support 20 models, and several 4.x versions are among them.

- **Fable:** `claude-fable-5-2`, `claude-fable-5-1`, `claude-fable-5`
- **Mythos:** `claude-mythos-5-2`, `claude-mythos-5-1`, `claude-mythos-5`, `claude-mythos-preview`
- **Opus:** `claude-opus-5-6`, `claude-opus-5-5`, `claude-opus-5`, `claude-opus-4-8`, `claude-opus-4-7`, `claude-opus-4-6`, `claude-opus-4-5-20251101`
- **Sonnet:** `claude-sonnet-5-6`, `claude-sonnet-5-5`, `claude-sonnet-5`, `claude-sonnet-4-6`
- **Haiku:** `claude-haiku-5-5`, `claude-haiku-4-5-20251001`

Two of the IDs carry a date suffix, `claude-opus-4-5-20251101` and `claude-haiku-4-5-20251001`.